**Catching YAML and schema errors in a Claude Code plugin**

YAML that fails to parse and fields that violate the schema are two mistakes a Claude Code plugin can contain. On March 17, 2026, release 2.1.77 extended plugin validation to find them, covering `hooks/hooks.json` as well as skill, agent and command frontmatter (the metadata block at the top of each file). The command that runs these checks is:

```bash
claude plugin validate
```